Kenji is renegotiating a printing contract for a regional magazine. He asked Claude how hard to push on price, and the answer could have applied to almost any buyer and any supplier. He had shared the contract but nothing about his own position.

Claude gives more relevant advice when the person details their situation. For contract negotiations, three things are worth explaining:

- what makes the buyer valuable to the vendor,
- whether the deal is urgent,
- what other options the buyer has.

Kenji writes back that the magazine has been a steady monthly customer for years, that the current contract still has four months to run, and that he holds quotes from two other printers. The more specific the details about his circumstances, the more useful Claude's recommendations become, so he gets advice that fits his case instead of generic guidance.